The Usage and Cost Analytics API and the Analytics APIs have similar names and different jobs on Claude Platform. The first reports token usage and cost, for a Claude Console organization or a Claude Enterprise organization. The second set reports either Claude Code use or how people use Claude in Claude Enterprise. Both are called from code once a program has its credential.